Which side dials first when claude.ai talks to a private Model Context Protocol (MCP) server through a Claude Enterprise tunnel? The organization's side does. A container in its network connects out to Anthropic with a connect token and remains connected, so the path is already open by the time a member uses the connector and Claude sends a request. That container is the tunnel client, `tunnel-client`.